Marcus set up an alert that fired whenever Claude Code refused a tool call. After his company updated to v2.1.315, the alert went quiet, although developers still report refusals. He has been hunting for an environment variable to switch the feed back on.

There is none. His alert listens for `claude_code.safety_event`, an OpenTelemetry event that Claude Code has stopped sending. Versions v2.1.312 and later don't emit it, and no setting turns it on.

For refused tool calls, the event to use is `claude_code.tool_decision`, which Claude Code logs when a tool permission decision is made. Marcus can rewrite the alert to match `decision` equal to `"reject"` and read `source` to see where the decision came from. The event has a gap: most Read, Write, and Edit calls refused by a `Read` or `Edit` deny rule are still refused but don't send it.